**Avoiding lost access when naming a channel manager**

A member can lose other access when they are moved to Custom roles, and adding them as a channel manager in Claude Tag can trigger that move. To keep an admin from doing this unawares, the release of October 8, 2026, Claude Code 2.1.295, put a check ahead of the move. It takes the form of a confirmation in Claude Tag admin settings.